An architect's assistant app has its own tool that fetches a site photo and a survey report. The developer has been typing text descriptions of both to pass back to the agent.

Managed Agents on Amazon Bedrock (beta) can take the real material. In a `user.custom_tool_result` event sent to `POST /anthropic/v1/sessions/{session_id}/events`, the optional `content` array holds text, image, document and web search result blocks. An image's `source` can be base64 data, a URL, or the `file_id` of a previously uploaded file. A document's `source` can be any of those or plain text, and a document block takes optional `title` and `context` fields.

```json
{
  "type": "user.custom_tool_result",
  "custom_tool_use_id": "<agent.custom_tool_use event id>",
  "content": [
    {"type": "image", "source": {"type": "file", "file_id": "<uploaded file ID>"}},
    {
      "type": "document",
      "source": {"type": "url", "url": "https://example.com/survey.pdf"},
      "title": "Site survey",
      "context": "Covers the north plot only."
    }
  ]
}
```